**Q: The JWT passes every check, but the person has no seat in the workspace. I assumed `invalid_grant` covers all rejections. Is that right?**

It isn't the right code here. In Enterprise Managed Auth for Claude connectors (Team and Enterprise plans), `invalid_grant` is used when the identity assertion fails validation, such as a bad signature. When the assertion is valid but the user isn't a member of the workspace or has no seat in it, your authorization server returns `access_denied`, following ID-JAG section 4.4.3. ID-JAG is the Identity Assertion JWT Authorization Grant, the format the assertion is based on. The rule holds for both identity provider-issued and Claude-issued assertions.

State the cause in `error_description`, because administrators see that text when they test the connection.